Google Play Store subscriptions to Claude are eligible for an in-place upgrade to the Team plan. In an in-place upgrade, the existing organization is upgraded directly, its organization ID stays the same, and some content carries over. This differs from Apple App Store subscriptions, which by default upgrade to a new, separate Team organization.